A freelance developer built a code-review bot on the Claude Agent SDK and logs token counts after every run, but her spreadsheet never lines up with what the runs really consumed. She takes output counts from each assistant message, throws away runs that failed, and records only `input_tokens`.

Accurate cost tracking in the Agent SDK needs three corrections. First, `output_tokens` on an assistant message is a placeholder, so the real output count has to come from the result message. Second, a conversation that fails partway still consumed tokens, so error results must be counted along with successful ones. Third, cached tokens have their own pricing: `cache_creation_input_tokens` cost more than standard input, and `cache_read_input_tokens` cost less.

Even with these fixes, `total_cost_usd` remains a client-side estimate. It suits development insight and rough budgeting, not billing her clients.